**First block or second? Don't assume**

Code that always reads the second item of a response's `content` array fails when there is only one. That can happen with `claude-opus-5-6` in the Messages API: an easy multiple-choice question might get no thinking at all, leaving just the block with the answer. A parser should handle both layouts, strip surrounding whitespace, and confirm that what remains is an allowed option such as `A`, `B` or `C`. The dependable handle is each block's `type`. In Python, with `message` as the response:

```python
answer = next(
    (block.text.strip() for block in message.content if block.type == "text"), None
)
is_valid = answer in ("A", "B", "C")
```